Token exchange, order finalization and shipping options each appear in the name of a tool available to Claude for shipping work. `auth_OAuth2TokenExchange` refers to an OAuth2 token exchange, `carriers-dp_scp_post_dp_carrier_finalize_order` to finalizing an order with a carrier, and `compat_scp_post_compat_shipping_options` to shipping options. The Claude marketplace shows all three among the tools of the Sendcloud plugin, alongside its analytics, brand, contract, checkout and event-subscription tools.